# Troubleshooting: skills are missing or can't be shared under the HIPAA configuration

**Applies to:** Claude Enterprise organizations with the HIPAA configuration applied, the setting that brings Claude Code (local mode) and Cowork (local mode) under the Business Associate Agreement (BAA). The switches named here are in the "Policy" tab of **Organization settings > Plugins & skills**, and an Owner controls them.

**Symptom: bundled or account skills don't appear.** Skills that ship with Claude Code, skills in a member's Claude account (uploaded by the member or provided by the organization) and the organization plugin marketplace all wait on the **Skills** setting. Claude's suggestions of skills and plugins do too.

**Symptom: a skill stored on my computer works in the terminal but not in Cowork.** Locally stored skills and plugins are available in the terminal and the Code tab unless managed settings turn them off. Cowork needs **Skills** turned on first.

**Symptom: I can't create a skill in Claude or Cowork.** Both **Skills** and **User-created skills** must be on.

**Symptom: I can't share a skill.** Sharing with one member or the whole organization needs skill sharing turned on, and sharing with a group needs **Share with groups**.

**Symptom: Record a skill is missing from Cowork.** This feature, in which Claude watches the screen, is not available, and no setting brings it back.

**Before changing any switch:** the BAA covers none of these skill and plugin features, even once they are enabled, so protected health information must stay out of them. Security scanning for skills and plugins is also unavailable while the configuration is applied, which means someone should review every skill and plugin before it is provided to members.